**Relativity plugin: workspace group tools**

The Relativity plugin for Claude manages the groups attached to RelativityOne workspaces with three tools:

```
relone_add_workspace_group
relone_remove_workspace_group
relone_list_workspace_groups
```

One is named for adding a group, one for removing a group and one for listing a workspace's groups. They are distinct from the plugin's tools for user membership in groups, such as `relone_add_user_to_group` and `relone_remove_user_from_group`.